After moving a nightly bookkeeping job from direct API calls to Managed Agents on Claude Platform, a developer goes looking for the switch that made Claude skip its reasoning. The old code had one, and the agent version now runs slower than the team would like.

That switch exists only on the Messages API. There, thinking (Claude's reasoning before an answer) is turned off by setting `thinking.type` to the value that the model accepts, such as `"disabled"` on Claude Haiku 5.5 or `"between_tools"` on Claude Sonnet 5.5, each at `high` effort or lower. On Managed Agents, thinking is always on and can't be turned off.

For the bookkeeping agent, the tool to use is effort: the developer lowers effort on the agent's model to get faster or cheaper responses. Any step that truly needs no thinking has to be a Messages API request.